**Getting clarifying questions and an executable plan from Claude Code**

A detailed plan that Claude can carry out, arrived at after Claude has asked you clarifying questions about the request, is what you receive from Claude Code when Plan Mode is active. The questions come up while Claude is analyzing the codebase and researching the implementation, and the plan follows them. Plan Mode is found in the Shift + Tab menu.